`compact-2026-01-12` and `compact_20260112` are two separate identifiers, and threshold compaction (beta) in the Claude Messages API needs both. The hyphenated one is the beta header. The underscored one is the edit type placed in `context_management.edits`. With both present, the API summarizes older context once input tokens reach the trigger, which defaults to 150,000 and can't be set under 50,000. This Python SDK call leaves the trigger at its default:

```python
client = anthropic.Anthropic()

response = client.beta.messages.create(
    betas=["compact-2026-01-12"],
    model="claude-opus-5-6",
    max_tokens=16000,
    messages=[{"role": "user", "content": "Help me build a website"}],
    context_management={"edits": [{"type": "compact_20260112"}]},
)
```